`/speed-to-lead` is the Claude for Small Business workflow for responding to inbound leads. It is a standing workflow that runs on a schedule the owner sets. When an inquiry arrives through the business's website, email, or chat, Claude qualifies it, drafts a reply offering two real openings from the owner's calendar, and logs it to the CRM (customer relationship management system). What happens next depends on the owner's choice. If the workflow has been allowed to run on its own, the lead can already be booked by morning. Otherwise the drafted reply waits for the owner's OK.